Before swapping one model ID in a veterinary clinic's back-office agent, its engineer wants a list of what might stop working. The agent runs on Claude Fable 5.1, operates a desktop booking program, and consults a second model for advice.

Four changes in Claude Fable 5.2 can break such code:

1. A failed prefix check, which tests whether anything before a thinking block has changed, returns a 400 error.
2. Most models can't read Claude Fable 5.2's thinking blocks. Switching back to Claude Fable 5.1 drops them with no error.
3. Declaring the earlier `computer_20251124` computer use tool returns an error on every platform except Amazon Bedrock. The `computer_toolset_20260801` toolset is the supported route.
4. With the advisor tool (beta), a Claude Fable 5.2 executor, the model doing the work, needs Claude Fable 5.2 or Claude Mythos 5.2 as its advisor.

Items 3 and 4 touch this agent directly.